An instructor is planning a seminar in which thirty students will survey AI papers with Claude. He has two practical worries. He does not want to spend the first session walking everyone through a sign-up for another service, and he does not want a student's request to alter anything in a shared database.

The Claude marketplace listing for Lacuna Research, a literature search connector for machine learning and AI papers, speaks to both in one sentence: "All tools are read-only and accessible without an account." Read-only means the tools retrieve information and do not change it. The statement applies to every one of the connector's 13 tools, from `search_lacuna` to `get_paper`. His students can use the "Add to Claude" button on the listing and begin searching papers, authors, venues, institutions and research directions.